A ticketing platform needs time to rehearse its sandbox migration, and the team worries that Google Kubernetes Engine (GKE) will upgrade the cluster first. They want to pause automatic upgrades without guessing at the setting.

For self-hosted Claude Managed Agents sandboxes moving from the Agent Sandbox add-on's `v1alpha1` API to `v1beta1`, the hold is a GKE maintenance exclusion. The kind depends on the cluster's version:

| GKE version | Exclusion |
| --- | --- |
| 1.35, or a 1.36 patch from 1.36.3-gke.1767000 | `no_minor_upgrades` |
| An earlier 1.36 patch, or 1.37 | `no_upgrades` |

GKE limits the length of a `no_upgrades` exclusion. With either kind, finish the move before the exclusion ends. The ticketing cluster runs 1.35, so the team configures `no_minor_upgrades` and schedules both the rehearsal and the real move inside that period.